Wedding seating plans get drafted by one model, which can ask a second model for guidance on difficult tables. The developer upgrades the drafting model to Claude Sonnet 5.5, leaves the second one as Claude Opus 4.7, and the Claude API rejects the request with a 400.

This arrangement uses the advisor tool. The model doing the work is the executor, and the tool's `model` field names the model it consults. With Claude Sonnet 5.5 as executor, these advisor models return a 400:

- Claude Opus 4.8
- Claude Opus 4.7
- Claude Opus 4.6
- Claude Sonnet 5
- Sonnet 4.6

Retrying won't help, because a 400 `invalid_request_error` is not retryable. The developer has to change the advisor tool's `model` away from these five, so swapping Claude Opus 4.7 for Claude Opus 4.8 would fail in the same way.